# Worked Example: Two Emails Through the Finance Email Tracker

This trace runs the TypeScript sample listener from the UI State and Components Specification of the email-agent demo (`anthropics/claude-agent-sdk-demos`). The listener asks an AI agent to classify each email against a schema with `isFinancial` (boolean), `confidence` and `amount` (numbers), the strings `category`, `date` and `description`, and a `type` limited to `"expense"`, `"income"` or `"other"`. Only the first two fields are required, though both emails here return all seven.

**Email one** is classified as an expense of 42.5 in `Groceries`, dated `2025-03-14`. Nothing is stored yet, so the read returns null and the listener builds a starting object:

```typescript
const stateId = 'financial_dashboard';
let state = await context.uiState.get<FinancialDashboardState>(stateId);
if (!state) {
  state = { expenses: [], income: [], categories: {}, monthlyTotals: {} };
}
```

The item, with `source` set to `email.messageId`, joins `state.expenses`. The `Groceries` category becomes `{ total: 42.5, count: 1 }`. Taking `date.substring(0, 7)` gives the key `2025-03`, whose totals become `{ expenses: 42.5, income: 0, net: -42.5 }`. The whole object is then written back and the email is labeled:

```typescript
await context.uiState.set(stateId, state);
await context.addLabel(email.messageId, 'Finance');
await context.addLabel(email.messageId, `Finance/${classification.category}`);
```

The result is `executed: true` with `actions` of `labeled:Finance` and `labeled:Finance/Groceries`.

**Email two** is income of 1200 in `Salary`, dated `2025-03-28`. This time `get` returns the saved object. The item is pushed to `state.income`, and no `Salary` entry appears in `state.categories`, since only expenses update category totals. The month now reads `{ expenses: 42.5, income: 1200, net: 1157.5 }`, and the email is labeled `Finance` and `Finance/Salary`.